**Q: Couldn't each Asana leader just ask Claude for their own renewals report? I assume the shared agent exists for consistency rather than because that's impossible.**

Your assumption matches what Asana Chief Product Officer Arnab Bose said about the digest from At-Risk Renewal, the AI agent that briefs Asana's leaders on at-risk renewals each day. "They could probably have Claude generate a report for themselves," he said in Anthropic's September 29, 2026 article on Asana. He then asked: "But how do we get to the place where there's standardization of the report, there's a shared workspace, and it keeps getting better with every single run?" His goal has three parts: a standardized report, a shared workspace, and improvement with every run.